Missing SCM connector metrics on the autoscaling orchestrator of a Claude Code self-hosted environment (public beta, Team and Enterprise plans) are normal if `--scm-connector-host` is unset, since neither series exists then. With the flag set, the connector proxies HTTP requests to that SCM host, and the running total since the process started appears as `claude_code_self_hosted_orchestrator_scm_connector_requests_forwarded_total`. An open WebSocket reads as `1`, and dialing or backing off reads as `0`, in `claude_code_self_hosted_orchestrator_scm_connector_connected`.